Every night, a script at a crossword-construction startup fires a tiny throwaway prompt at each Claude model, only to see which ones let Claude run code in a sandbox. The prompts cost tokens, and the team has to interpret whatever comes back.

The Models API on Claude Platform answers the question before any message is sent. The code execution tool is the server-side tool that gives Claude a sandboxed container for Bash commands and file work, and each model reports whether it accepts that tool in this field:

`capabilities.server_tools.code_execution.supported`

The script should read that nested value and drop the test prompts. It should skip the shorter top-level field, `capabilities.code_execution`, despite the matching name. That one covers a different matter: whether code running in the sandbox can call the request's other tools, as in programmatic tool calling.